The Instacart plugin for Claude covers three tasks, according to its listing in the Claude marketplace. Users can find nearby stores, they can check whether products are available, and they can turn meal ideas and recipes into groceries that are delivered. In the listing's exact words, the plugin lets people "Find nearby stores, check product availability, turn meal ideas and recipes into groceries delivered."